A patient advocate reviewing a draft protocol asks what enrolled people will be told if a new danger turns up mid-study. Section 8.3.7, as written by Anthropic's clinical trial protocol skill, names three triggers: new safety information that may affect risk/benefit or willingness to participate, a SUSAR (Suspected Unexpected Serious Adverse Reaction) at this site or any other, and a protocol amendment addressing new risks. The investigator notifies participants, provides a written summary, allows questions, and documents the notification in study records. If new risks are identified, the informed consent form is amended and submitted to the IRB for approval. Currently enrolled participants go through re-consent, and new participants sign the updated form. Participants always keep the right to withdraw, and the skill notes that new safety information may prompt some to do so.